The 5-minute cache write and the 1-hour cache write are the two ways Claude Haiku 4.5 bills for putting tokens into the prompt cache. The first costs $1.25 / MTok and the second $2 / MTok, where MTok stands for a million tokens. Both sit above the model's $1 / MTok base input price. A cache read goes the other way, at $0.10 / MTok. That read price is specific to Claude Haiku 4.5, since cache read pricing differs by model.